An inventory assistant for a hardware shop keeps one growing Claude conversation. The previous request ended at block 15 and stored its prompt there. A clerk then pastes 20 supplier notes as separate blocks, the request reaches 35 blocks, and nothing is reused.

This is a lookback miss in Claude prompt caching. The app places its breakpoint, the `cache_control` marker, on the final block. From block 35 the system checks 20 positions, counting the breakpoint as the first: blocks 35 down through 16. The entry at block 15 lies one position outside that range. Any breakpoint 20 or more blocks beyond the most recent write misses in the same way.

To recover the hit, mark block 15 with `cache_control` in addition to block 35. The second breakpoint opens its own lookback window at block 15, where it matches the entry that the earlier request wrote.